The agent behind a board-game rules explainer has no geography set for its model. Its developer wants a single session on `claude-opus-5-6` served by US inference, as a trial, without editing the agent.

Claude Managed Agents (beta) handles this through a `model` override in an `agent_with_overrides` object, which changes configuration for one session. Adding `inference_geo` pins where the session's model requests are served. In Python:

```python
session = client.beta.sessions.create(
    agent={
        "type": "agent_with_overrides",
        "id": agent.id,
        "model": {"id": "claude-opus-5-6", "inference_geo": "us"},
    },
    environment_id=environment.id,
)
print(session.agent.model.inference_geo)
```

The model `id` has to be restated even if the agent already uses that model, because the override replaces `model` in full. The response echoes the pin in `session.agent.model.inference_geo`. At creation, the value is validated against the workspace's `allowed_inference_geos`. Most session samples need changes on Amazon Bedrock.